To keep a user from seeing an error when a refusal's credit token turns out not to work, ask the Claude Messages API to serve the retry anyway and charge the normal price. A plain token string fails with a 400 error by default. Wrapping the token in an object changes that, as this Python argument to `client.beta.messages.create` shows:

```python
fallback_credit_token={"token": token, "mode": "best_effort"},
betas=["fallback-credit-2026-07-01"],
```

This is the `best_effort` redemption mode of fallback credit, the beta feature that lowers the cost of retrying a refused request on another model.